**Why a long Claude Code session keeps going**

A Claude Code session can run for a long time without stopping when its context window, which holds instructions, file reads and responses, starts to fill. As usage approaches the limit called the auto-compact window, Claude Code summarizes the history in structured form and puts that summary in place of the earlier messages. No command is needed to trigger this. The behavior is known as automatic compaction, and its mechanics match what happens when you type `/compact` yourself.